**How to reach Anthropic support as a user in the EU**

If you use Anthropic's services from within the EU and want to raise something with Anthropic, the route runs through a chat tool in the Claude Help Center.

1. Go to the Claude Help Center page titled "Designated Point of Contact for Users in the EU", at https://support.claude.com/en/articles/11595103-designated-point-of-contact-for-users-in-the-eu.
2. Open the chat tool from that page.
3. Use the chat tool to open your support inquiry.

This chat tool has a formal role in addition to its practical one. Anthropic has designated it as its single point of contact for EU users under the DSA. An EU user looking for Anthropic's DSA contact and an EU user wanting to open a support inquiry therefore end up at the same tool.

The same page carries a disclosure about how many people in the European Union Anthropic's online services reach. Article 24(2) of the DSA places obligations on Anthropic, and in line with them Anthropic publishes information on its average "monthly active recipients", the term used for the people counted in this measure. The average is calculated over a period of six months.

Expect that information to change over time. Anthropic keeps monitoring the average number of monthly active recipients of its services in the EU and has committed to publishing an update at least every 6 months, so check which six-month period a statement covers before you repeat it.